**How do I spot a tool call that the server killed, rather than one that finished? I'm using async tools in Claude Managed Agents.**

Look at the call's result event. With async tools (Managed Agents is in beta, header `managed-agents-2026-04-01`), the agent makes tool calls from scripts, and the server closes a call by writing a result with `is_error` set to `true`. Java and PHP spell the field `isError`; C# and Go spell it `IsError`.

Which event carries that result depends on the kind of tool:

| Kind of call | Event type |
| --- | --- |
| One of the agent's custom tools | `user.custom_tool_result` |
| MCP tool | `agent.mcp_tool_result` |
| Built-in tool | `agent.tool_result` |

A handler that watches for closed calls needs to cover all three types.